**`key` with `repeat`, and `hold_key` with `duration`**

`key` presses keys in the Claude API's browser use tool (`browser_toolset_20260801`). Its `text` can be a single key (`"Enter"`), a chord joined with `+` (`"ctrl+a"`), or a sequence separated by spaces (`"Backspace Backspace"`). The optional `repeat` runs from 1 to 100 and defaults to 1:

```json
{ "text": "Backspace", "repeat": 5 }
```

`hold_key` keeps a key or chord pressed instead, taking `text` plus a `duration` between 0 and 30 seconds. The API states these ranges to Claude without enforcing them, so your application validates them.